**Q: I spend most of my day in Claude Code. Is the Blender integration locked to the Claude Desktop app, or can I drive Blender from other tools?**

It isn't locked to Claude Desktop. The Blender connector is built on the Model Context Protocol (MCP), an open standard, and it works with other MCP clients, Claude Code among them. The browse-and-add steps for the connector apply to Claude Desktop. For setup outside that app, follow Blender's MCP server documentation and the Claude Code MCP guide. One place it won't run is claude.ai in the browser, since the connector needs Blender running on the same machine as Claude.